A 2,000-token prompt is long enough to cache on Claude Haiku 5.5 but too short on Claude Haiku 4.5. The setting behind that difference is the model's minimum cacheable prompt length for prompt caching: Claude Haiku 5.5 needs 512 tokens, while Claude Haiku 4.5 needs 4,096. Agent workloads with small prompts can sit under the larger number most of the time. When Anthropic ran its Claude Managed Agents task set in October 2026, prompts of roughly 4,100 tokens or less left Claude Haiku 4.5 without caching on 80% of the requests it handled.